Hosting a CMEK key (the customer-managed encryption key that wraps the data keys Anthropic uses for your stored data) is the job of a cloud key service. Anthropic supports three of them:

- AWS KMS
- Google Cloud KMS
- Azure Key Vault

The cloud provider that holds the key might bill you for it.